Developers who want a fast start on an application that uses the Claude API can begin from an existing project instead of an empty folder. Anthropic publishes a set of such starting points, each meant as a foundation to be extended and adapted to the developer's own requirements. The set is named Claude Quickstarts, and it lives on GitHub in the repository anthropics/claude-quickstarts.